**We generate very long reports in batches on Claude Haiku 5.5. If I switch to a Sonnet or Opus model, which ones keep the 300k output limit?**

Eight models other than Claude Haiku 5.5 support up to 300k output tokens under the same conditions: requests go through the Message Batches API and carry the `output-300k-2026-03-24` beta header.

- **Opus:** Claude Opus 5.5, Claude Opus 5, Claude Opus 4.8, Claude Opus 4.7, and Claude Opus 4.6
- **Sonnet:** Claude Sonnet 5.5, Claude Sonnet 5, and Claude Sonnet 4.6

Match your exact version number against that list before switching, since support is given per model version. The higher limit is a beta feature of batch requests and is separate from each model's max output on the synchronous Messages API.